Some tasks need speed and intelligence together, and the Claude API model meant for them is Claude Sonnet 5.6. A request selects it with the ID `claude-sonnet-5-6`. Other tasks mainly need to be quick and cost-effective, which is the role of Claude Haiku 5.5 (`claude-haiku-5-5`). The version numbers in the two IDs differ: the Sonnet ID ends in `5-6`, while the Haiku ID ends in `5-5`.